**Troubleshooting: a saved transcript never matches the next run**

*Symptom.* You saved the console output of the Python program from the Claude Managed Agents async tools tutorial (beta, header `managed-agents-2026-04-01`), ran it again, and a diff shows changed sentences and messages in a new position.

*Background.* The program talks to a release agent on `claude-opus-5-6`. It sends "Deploy main to staging.", runs the custom tool `deploy` in the background, sends "While that runs, draft the release note.", and prints the text of each `agent.message` event.

*Cause 1: normal variation.* Both the wording and the order of that agent's messages differ from run to run. A mismatch in either is expected and does not point to a bug in the client.

*Cause 2: a close race.* The placeholder for deployment code is brief:

```python
def run_deploy(tool_input: dict[str, object]) -> str:
    time.sleep(2)
    if "branch" not in tool_input:
        raise ValueError("branch is required")
    return "Deployed to staging."
```

After only 2 seconds of sleep, the deploy can be complete before the agent has written the release note.

*What to compare.* Look at the final line. The agent's messages come first, and a normal run closes with this text, which shows that the turn is over:

```text
Session idle: end_turn
```

*When to look further.* Check whether your setup still fits the case that the program was written for. It assumes one `deploy` call, no budget, and no other call that waits on the client. It should also be used only with tools on `always_allow`, since it never inspects a call's permission outcome. Moving it into an application means replacing the stand-in with your own code and handling failures.